**Migrating Claude Desktop from a cloud provider to Claude Enterprise**

The Claude Desktop migration to Claude Enterprise moves an organization's desktop app off a cloud provider such as Amazon Bedrock while keeping each user's local chats, sessions, projects, tasks, and skills. It starts with IT changing the app's configuration. After that change, a user's work comes across when that user signs in to Claude Enterprise on the same computer where the work was done. Some items need an extra step, and skills, for example, migrate only after the administrator turns on the skills settings.